Optional properties, those left out of a schema's `required` list, are an unreliable way to handle missing data in Claude structured outputs. A supported model such as `claude-opus-5-6` might skip an optional property even when the input does hold a value for it. The recommended alternative is to keep the property required and allow `null` for inputs that might lack the value.